# Design note: where each Code Review control lives

Code Review, the Claude feature that reviews GitHub pull requests for organizations on Team and Enterprise plans, splits its controls across three places. This note maps each question a team might ask to the control that answers it.

## What gets flagged: files in the repository

With no customization, a review concentrates on correctness, meaning bugs that would break production. To change what it flags, add guidance files to the repository:

```
REVIEW.md
CLAUDE.md
```

## How thorough reviews are: the review level

The review level (Quick, Standard, or Deep) belongs to administrators. An Owner or Claude Ship admin picks one level that applies across the organization. The same roles can override that choice for a particular repository, so a routine codebase might run at Quick while a critical one runs at Deep.

## When reviews happen: a repository setting plus a comment

After Code Review is turned on, an Owner can change the setting for when reviews run, repository by repository. That setting doesn't remove the manual route. Under any option, a person with write access to the repository can start a review by commenting on the pull request:

```
@claude review
```

## Summary

| Question | Control | How it is changed |
| :- | :- | :- |
| What is flagged? | `REVIEW.md`, `CLAUDE.md` | Add the files to the repository |
| How thorough? | Review level | Owner or Claude Ship admin |
| When do reviews run? | Per-repository setting | Owner |
| Review this pull request now? | `@claude review` comment | Someone with write access |